An operations lead at a trading firm wants one rule that gathers all network and fee charges for a wallet. To be thorough, he sets `fees: ONLY` and also adds `subtxType: GAS`.

The second setting works against him. In a TRES Finance rollup rule, the `fees` setting has three values:

- `EXCLUDE` drops GAS/FEE sub-transactions.
- `ONLY` keeps only GAS/FEE sub-transactions.
- `INCLUDE` keeps all of them.

The tres-rollup-review skill in the TRES Finance plugin for Claude Code calls out his combination as a gotcha. Since `fees: ONLY` already selects both GAS and FEE, a gas/fee rollup needs `fees: ONLY` alone. Adding `subtxType: GAS` on top is redundant, and it narrows the rule to GAS, which drops FEE. To capture both kinds of charge, he should remove the `subtxType` value and keep `fees: ONLY`.